A structure-prediction screen that scores a target's known partner no differently from a shuffled sequence tells a team little about its de novo designs. For that reason the controls come first when moving from the sample target to a target of one's own. The brief itself stays the same, filled in with the team's construct, structures, reference panel and constraints. Antibody controls need lower expectations, since some of them are likely to be missed by the screen. The guidance belongs to Binder Gauntlet, the miniprotein binder skill in the anthropics/life-sciences repository.